`{"status": "ignored"}` and `{"status": "ok"}` are the two bodies that Anthropic's sample Python webhook handler for self-hosted Claude Managed Agents workers (beta) sends with a 200. The first answers any verified event whose `event.data.type` is not `session.status_run_started`, and no queued work runs for it:

```python
if event.data.type != "session.status_run_started":
    return {"status": "ignored"}, 200
```

The second is returned for a `session.status_run_started` event, after the queued work finishes.